**Split results across purposes in the claude-for-legal worker-classification skill**

The worker-classification skill in Anthropic's claude-for-legal repository anticipates that classification tests can disagree depending on the legal purpose they serve. Its example is a worker who is defensible as an independent contractor for federal tax but fails a state wage/hour test. When a split like that arises for a proposed engagement, Claude is instructed to say so explicitly. It must also name the purpose and the jurisdiction that control.